The owner of a small equipment rental business had a helper built that answers staff questions from a long operations manual. Every question goes to Claude with the full manual attached. The manual fits in the prompt, so nothing fails outright, yet replies are slow, the bill is higher than expected, and answers are less sharp than he hoped.

These symptoms match the drawbacks of putting an entire large document into a prompt, which go beyond the hard limit on how much text Claude can process. Claude becomes less effective with very long prompts. Larger prompts also cost more money and take longer to process.

Retrieval Augmented Generation (RAG) is the technique to consider. RAG breaks the manual into smaller chunks and includes only the chunks relevant to each question. Claude can focus on the relevant content, and the smaller prompts cost less and run faster.